A video production company screens pitch decks that staff upload to Claude. Its developer notices that an employee padded a rejected deck with images and the larger version went through unexamined.

The setting to look at is **Files over the limit**, part of file checks (in beta) in Inference hooks for Claude Enterprise. Found under **Check files**, it decides what happens to a covered file above the organization's size limit.

**Allow with no check** passes the file without a file frame, the message that asks the AI security server for a verdict. A member can therefore skip the check by making a file larger than the limit. **Block**, the default, refuses the file, except in shadow mode (where a deny blocks nothing) or outside the rollout percentage of inspected requests. Selecting **Block** saves right away and reaches every Anthropic server in about a minute.